**Q: Weird one. My chat backend on Claude Platform on AWS posts events into a Managed Agents session just fine, but it gets denied the moment it opens the stream. What am I missing?**

Most likely `GetSession`. Writing and reading session events are authorized by different IAM actions, and being allowed one doesn't give you the other. Since sending works, your principal already has `UpdateSession`, the action behind `POST /v1/sessions/{id}/events`. The stream at `GET /v1/sessions/{id}/events/stream` is checked against `GetSession`, and so is the plain listing at `GET /v1/sessions/{id}/events`.

A backend that sends events and also streams them must be allowed both actions:

```text
aws-external-anthropic:UpdateSession
aws-external-anthropic:GetSession
```